A developer of a travel-itinerary agent notices old conversations piling up and proposes moving the agent's tools onto the company's own servers. The hope is that running things in-house will also change how long the conversation history is kept.

The move would not do that. Claude Managed Agents (beta) offers two places to run tools, a cloud environment secured by Anthropic and a self-hosted sandbox secured by the developer. Neither option changes how long Managed Agents keeps session history, and neither changes its compliance coverage.

Sessions are stateful resources, and their transcripts persist until they are deleted. To deal with the pile of old itineraries, the developer stores the events worth keeping in the company's own logs and deletes sessions that are no longer needed. The hosting decision can then rest on whether the tools must run on infrastructure the company controls.